**Troubleshooting: API requests fail after a PgBouncer mode change (self-hosted Claude Managed Agents)**

*Symptom.* You changed `pool_mode` to `session` on PgBouncer, the pooler in front of your database, while preparing for release 0.20.0. Some API requests now fail, and sessions have stopped answering.

*Likely cause.* PgBouncer switched mode without being restarted. In that situation sessions can stay silent for several minutes unless you restart your servers.

*Check the setting.* Confirm that `session` is set in `pgbouncer.ini` or in your provider's settings, and look for an override on your database or user that still needs the change.

*Fix when you run PgBouncer yourself.* Issue its `SHUTDOWN` command, then start PgBouncer again.

*Fix when you only reloaded PgBouncer, or a provider manages it.* The servers need a restart immediately after the change. On Kubernetes:

```bash
kubectl -n cma-server rollout restart deployment -l anthropic.com/role=server
```

On Docker Compose, from the directory of the running stack:

```bash
docker compose restart cma-server
```

If that stack is 0.15.0 or earlier, the service is called `cma-onprem`, so put that name in the command. The same naming applies when you roll back: a return to 0.15.0 or earlier uses `cma-onprem` for the service, and a return to 0.14.0 or earlier uses `cma-onprem-admin` in place of `cma-server-admin`.

*Check capacity as well.* Before the switch, the database and every pool should allow 58 connections per server on Kubernetes or 29 per server on Docker Compose.

*Verify.* Wait until the restart completes, then start a session. Some failures during the switch itself are possible, which is the reason to do it when traffic is low.